**Worked Example: A Web Developer Asks About Two Meeting Rooms**

Suppose a developer building on the Zoom Meeting SDK asks, "How do I attend two meeting rooms at the same time?" That exact wording is quoted as a common forum question on the page "Multiple Meetings and Multiple Instances", a reference in the meeting-sdk skill of the Zoom plugin. The plugin is a partner-built Claude plugin found in the GitHub repository anthropics/knowledge-work-plugins.

A reply based on that reference would first state the constraint. In most SDK/client integrations, the reference says, one Meeting SDK client instance is built around a single active meeting session at a time.

The reply would then gather the three details that the reference says to clarify. The first is the platform, chosen among Web, Windows/macOS, Android/iOS and Linux; in this example the developer answers Web. The second is whether audio/video is needed in both meetings concurrently, or whether monitoring or viewing one meeting while connected to the other is enough; this developer wants audio and video in both. The third is whether there are any compliance constraints, with recording and transcription given as examples; this developer reports none.

Finally, the reply would lay out the options that the reference says usually work. Two separate browser profiles or containers is the option meant for web, on the condition that the environment supports it. Two separate processes is the option for desktop apps, so it would be the match if the developer had a desktop app instead. Two devices remains available as well, and the reference calls it the simplest operationally.